Acceptance of the Business Associate Agreement (BAA), Anthropic's agreement for HIPAA readiness on Claude Platform on AWS, triggers an email recording the acceptance. It goes to the address entered during account setup. One additional recipient is possible, on two conditions: the address is entered before accepting, and it shares the domain of the account setup address. Accounts whose setup address uses a public email provider can't add a second recipient. Anthropic might not send the email if any workspace has a customer-managed encryption key.